Each stage in the life of a Linked billing app on Claude Platform (beta) has a label. An unpublished app is marked **Testing**. While Anthropic examines the app, or a change to it, the label is **In review**. If that review ends without approval, you see **Not approved**. A live app that eligible customers can link to shows **Active**. All four labels are displayed on the OAuth apps page of the Claude Console.